**What do I get back from Research in Claude?**

*So I'm torn between product design and product management, and a friend told me to try Claude's Research feature. Before I do, what does the output look like? I like knowing where claims come from, so a few unsourced paragraphs wouldn't help me much.*

Research delivers a thorough report, and the report comes with source citations, so you can see where the information came from. To build it, Claude searches the web and your tools.

For your decision, enable Research from the (+) menu in the chat bar and ask for an in-depth analysis of the two roles and the companies you're considering. Smaller questions that come up along the way, like a recent industry event, are better handled by Web Search, which is meant for quick, specific answers.